# The Valuation Football Field in an Initiating-Coverage Report

Anthropic's financial-services GitHub repository includes an equity-research plugin, and that plugin contains a skill called initiating-coverage. Task 4 of the skill, Chart Generation, produces the figures for the report. Among the charts it marks as mandatory is the Valuation Football Field, which carries the title "Figure 32 - Valuation Football Field" and is written to the file `chart_32_valuation_football_field.png`.

A football field chart places several valuation methods on one price-per-share axis. Every method receives a single horizontal bar that begins at the low end of its range and stops at the high end, and a dollar label sits at each end of the bar. Two vertical lines cross the bars: a red dashed line at the current share price and a solid black line at the target price.

The football field belongs to the Valuation group of required charts, alongside chart_28, the sensitivity heatmap for the DCF (discounted cash flow) valuation. Five more required charts fill out the group:

- chart_29: DCF Valuation Waterfall
- chart_30: Trading Comps Scatter Plot
- chart_31: Peer Multiples Comparison
- chart_33: Price Target Scenarios
- chart_34: Historical Valuation Multiples

All of these follow the formatting rules that Task 4 sets for every chart. Each is rendered at 300 DPI in a professional color scheme, has clear labels, legends and titles, shows a figure number (the skill's example is "Figure 5 - Company Timeline"), and cites its source at the bottom. In the sample code for Figure 32, that bottom line reads "Source: [Firm] estimates".